**What your JWT library may leave unchecked**

A library reporting success doesn't mean a Sign in with Claude (beta) ID token is fully validated. Signature and expiry are covered by most libraries, which takes care of `exp` being in the future. Issuer and audience often go untested unless you pass what they should be: `https://identity.anthropic.com/users` for `iss`, and your app's client ID for `aud`. One comparison belongs in your own code: the random value saved with the browser session before the redirect must equal the token's `nonce`. A single failure means rejecting the token.